`StartCapture`, a method in the Zoom plugin's Raw Video Capture example for the Zoom Video SDK, begins recording one user's raw video. It builds the filename `video_<username>.yuv`, creates a `RawVideoCapture` delegate for it, gets the user's `IZoomVideoSDKRawDataPipe`, and subscribes at 720p. The pipe is stored only on success, while a failure deletes the capture and removes it from the map. With logging left out:

```cpp
IZoomVideoSDKRawDataPipe* pipe = user->GetVideoPipe();
if (pipe) {
    ZoomVideoSDKErrors err = pipe->subscribe(
        ZoomVideoSDKResolution_720P,
        capture
    );

    if (err == ZoomVideoSDKErrors_Success) {
        m_pipes[user] = pipe;
    } else {
        delete capture;
        m_captures.erase(user);
    }
}
```